Everything is provisioned for an accessibility-audit service that works on website repositories: the agent names GitHub's tool server, the environment exists, and the login is stored. What remains is starting a run that can actually sign in to that server.

With Claude Managed Agents in the Anthropic Java SDK (beta), a run is a session, and the session is the object that brings credentials. A vault stores credentials for MCP server URLs, MCP servers being the outside tool servers an agent declares without authentication. `addVaultId` supplies that vault when the session is created.

```java
var session = client.beta().sessions().create(SessionCreateParams.builder()
    .agent(BetaManagedAgentsAgentParams.builder()
        .id(agent.id())
        .version(agent.version())
        .build())
    .environmentId(environment.id())
    .asyncTools(BetaManagedAgentsSessionAsyncToolsEnabledParams.builder().build())
    .addVaultId(vault.id())
    .build());
```

Here `agent`, `environment` and `vault` were created beforehand. The typed `BetaManagedAgentsAgentParams` reference carries the agent's ID and version. The agent is reused by ID and is not recreated in the request path.